**To smoke-test a deployment I've been editing its cron expression to a couple of minutes from now, then changing it back. Is there a less hacky way?**

Yes, trigger a manual run. Scheduled deployments in Claude Managed Agents (beta, header `managed-agents-2026-04-01`) have a call that creates a session immediately and leaves the schedule untouched. In Python:

```python
client.beta.deployments.run(deployment.id)
```

Over HTTP it is `POST /v1/deployments/{deployment_id}/run`. This is the intended way to test a deployment before committing to its schedule. Because it works while the deployment is paused, you can pause, test as needed, and unpause once you're satisfied.

Each manual trigger writes a deployment run record with `trigger_context.type: "manual"`, whereas cron firings show `"schedule"`. Manual runs emit no `deployment_run.*` webhook events, so they won't exercise a handler for those.